In the `Anthropic.Exceptions` namespace of the Claude C# SDK, `AnthropicException` is the broadest class, covering error responses, error events in a stream, and connection failures before a response arrives. It misses two cases that .NET reports with its own types. `TaskCanceledException` (`System.Threading.Tasks`) signals a client timeout, where the SDK stopped waiting. `IOException` (`System.IO`) signals a connection that dropped in mid-stream. Below, `CallClaudeAsync` stands for your own method.

```csharp
try { await CallClaudeAsync(); }
catch (AnthropicException) { /* SDK errors */ }
catch (TaskCanceledException) { /* client timeout */ }
catch (IOException) { /* dropped stream */ }
```